**I passed my in-process MCP server to `setMcpServers()` again, hoping for a fresh instance, but the old one is still there. How do I restart it?**

In the TypeScript Agent SDK, naming an in-process SDK server that was already registered, whether through the `mcpServers` option or an earlier `setMcpServers()` call, keeps its running instance and its timeout. To get a new instance outside a cloud session, use two calls: omit the server from the first, then name it in the next.

Policies behave differently from the instance. If you pass a `tools` policy list for the server, it replaces the existing policies, and an empty list counts as a replacement too. Leave the list out and the current policies stay in place.